A thinking block, the part of a response that carries the model's reasoning, has limited portability when Claude Fable 5.2 or Claude Mythos 5.2 produces it. It works in two places: the account that produced it and any account linked to that one. If some other account includes the block in a request, the API removes it before the model receives the input. No error comes back, and the request succeeds without that earlier reasoning.